# Network reach of the advanced file analysis sandbox in Claude Desktop on 3P

Chat in Claude Desktop on third-party (3P) is a conversational surface for quick questions and drafting. With advanced file analysis, Claude can also run code against attached files, inside an isolated local virtual machine called the sandbox. In Claude Desktop 2.42304.0 or later, commands in that sandbox can use the network.

The configuration key `allowedEgressHosts` sets the boundary. A sandbox command can contact the hosts in that list. An unset list and an empty list have the same effect: ordinary commands are allowed no host at all.

Plugins are the exception. When a plugin adds a command-line tool to the sandbox, that tool can also reach the hosts that its plugin declares, whether or not those hosts appear in `allowedEgressHosts`. This holds even when the list is empty.

A web request to any other host gets the response `403 Forbidden` with the header `X-Proxy-Error: blocked-by-allowlist`. With `pip install`, the same block appears as `Tunnel connection failed: 403 Forbidden`.

The list serves more than the sandbox. Web fetch in Chat uses it too, so a host added for web fetch is also open to sandbox commands, unless its entry opens the host to web fetch alone. This matters at update time. Once a device moves from an earlier version to 2.42304.0 or later, sandbox commands can reach the listed hosts without any configuration change, in existing conversations as well as new ones. By default these commands run without an approval prompt, and they can upload anything that the sandbox can read to a listed host and run what they download from one.